**The first scan is still running: is something wrong?**

Jonas, a game-server developer, set up scanning for a large repository before lunch. An hour later it hasn't finished, and he is keeping the browser tab open in case closing it cancels the work. He has also added a calendar reminder to rescan every Monday.

He needs neither. When a Project is created in Claude Security (a beta feature of Claude.ai for Claude Enterprise accounts), Claude reads the code, writes a threat model, and runs a deep baseline scan. That scan may take several minutes or hours, depending on the size of the repositories, and Jonas can leave the page while it runs. Findings show up on the Project's Findings tab as Claude reports them.

After the baseline, Claude checks for new commits and scans for vulnerabilities continuously.